A freelance designer is relaunching a yoga studio's website, with all media kept in Cloudinary. The big banner picture has a distracting backdrop, the class videos raise format questions, and the studio's staff will keep adding photos after she leaves. She wants sample wording for asking Claude about each.

The listing for the Cloudinary plugin for Claude has example requests that match all three:

- "Remove the background from my hero image and replace it with a gradient"
- "Show me the Cloudinary docs for video transcoding options"
- "Set up a Mediaflow to auto-optimize images on upload"

Background removal is among the effects that the plugin's transformations skill supports, and a documentation skill fetches live Cloudinary docs. Mediaflows are automated media workflows. For the third request she should note that the Mediaflows server requires manual API key setup, while the account itself connects via OAuth.